**Q: If I just uninstall the Claude app in Slack and skip the Disconnect step, our Claude history is preserved, isn't it?**

No. Uninstalling the Claude app from a Slack workspace deletes the same Claude Tag data that disconnecting does, and it makes no difference whether you disconnected beforehand. That data includes the workspace's sessions and transcripts, its memory, channel routines and published artifacts, its scopes with their instructions and bundle bindings, and members' Slack-to-Claude account links.

There's an exception on Slack Enterprise Grid, so check how uninstalling behaves there if your company uses it. To pause Claude without uninstalling or disconnecting, turn off **Enable Claude Tag in Slack** at `claude.ai/admin-settings/claude-tag`.